**Q: I searched the `messages` part of the Claude API reference for the Managed Agents refusal fields and only found `refusal_stop_details`. Am I in the wrong place?**

You are. `refusal_stop_details` on `messages` describes refusals in the Messages API. The Claude Managed Agents definitions sit under `beta/sessions/events` in the API reference, and there are two of them:

- `beta_managed_agents_session_refusal`
- `beta_managed_agents_session_refusal_stop_details`

Search for those exact names. They're the schemas to consult when you handle the `session.status_idle` event, which reports a refused turn after the session goes idle. While you're reading them, keep the detection rule in mind: a Managed Agents turn was refused when `stop_reason.type` or `stop_details.type` is `refusal`, and either one can be the only sign.